`cma-server.example.yaml` is an example file that ships at the top of the self-hosted Claude Managed Agents release archive. It annotates the common keys of the server's YAML settings file, so it is a place to check what those keys mean while you configure a deployment. If your server rejects a setting even though the self-hosted documentation shows it, the remedy is to upgrade the server.